`generated_files` is the array on a chat's messages that lists tool-generated files in the Claude Compliance API, and Get chat messages is the call that exposes it. The array is useful when a `claude_gen_file_...` ID returns 404 although its chat is not deleted. Confirm the ID against the array. A file that is no longer listed there might have been deleted on its own, separately from the chat it was created in.